Divide by 100 to turn the quantity on a marketplace invoice for Claude into US dollars: 2,500 units represent $25.00 USD of fees owed, with any discounts already taken into account. The arithmetic works because each unit is fixed at one cent ($0.01 USD). That unit is the Claude Consumption Unit (CCU), which replaces per-MTok (per million tokens) invoicing on Marketplace Platforms like Claude in Microsoft Foundry and Claude Platform on AWS and is used for nothing other than that invoicing.